A penetration tester spots two settings in a mail server that together weaken a security check badly. Then she notices the server prints a warning about exactly that pairing when it starts, and she must decide whether it still belongs in the results.

In the Claude Security plugin for Claude Code, the Configuration Interaction Audit (stage 3 of the attack-surface-analysis skill) leaves such a pairing out. A combination whose joint effect the developer anticipated is not a finding, whatever the effect. Any one of three signs shows anticipation: configuration validation rejects the combination, the program warns about it at startup, or the documentation describes the joint effect. Claude records such a combination as known and moves on. Known combinations prove coverage, but they do not appear among findings.